Claude Platform on AWS serves List Session Resources, the beta endpoint that lists a Managed Agents session's resources, from a host that includes the AWS region:

```
https://aws-external-anthropic.$AWS_REGION.api.aws/v1/sessions/$SESSION_ID/resources
```

The example request for this platform sends `anthropic-version: 2026-10-21` and `anthropic-beta: managed-agents-2026-04-01`. It also sends the workspace ID as a header, `anthropic-workspace-id: $ANTHROPIC_AWS_WORKSPACE_ID`, in addition to its AWS credentials.